**Q: RCP blocks outside principals. Exact edit to let Anthropic through for EFS storage?**

For customer-owned S3 storage in Enterprise Frontier Safeguards (EFS, beta), add Anthropic's AWS account to the Deny statement of the resource control policy (RCP) that blocks outside principals. The new line is `aws:PrincipalAccount`, placed beside `aws:PrincipalOrgID` under `StringNotEqualsIfExists`:

```json
{
  "Sid": "EnforceOrgIdentities",
  "Effect": "Deny",
  "Principal": "*",
  "Action": ["sts:*", "s3:*", "kms:*"],
  "Resource": "*",
  "Condition": {
    "StringNotEqualsIfExists": {
      "aws:PrincipalOrgID": "o-exampleorgid",
      "aws:PrincipalAccount": "804820989669"
    },
    "BoolIfExists": { "aws:PrincipalIsAWSService": "false" }
  }
}
```

If the statement already has accounts under `aws:PrincipalAccount`, don't write a second line. Put `804820989669` into the existing list. Ask the team that manages your AWS organization's policies to make the edit.